**Synthesized manifests in step 30 of validate-plugins**

Step 30 of the `validate-plugins` action in anthropics/claude-plugins-community, which validates external Claude plugins, handles one case specially. For a `strict:false` entry with no `plugin.json`, it writes a synthesized minimal manifest into the isolated clone directory before validating. The file is produced with `jq -n`, a system tool. Nothing from the cloned repo is read or run to produce it, and the clone directory is discarded after validation.